Ruben builds software for a language school. Teachers repeat the same routines with Claude each week, such as drafting a vocabulary quiz or planning a lesson, and many forget the steps. He wants ready-made routines that any teacher can find and start easily.

On an MCP (Model Context Protocol) server, the primitive for this need is prompts. Use prompts to implement predefined workflows that users can easily access. Tools would not match, since they extend Claude's capabilities and Claude chooses when to call them. Resources would not match either, since they bring data into the app. Ruben should define the quiz and lesson routines as prompts, which teachers can then trigger through a button, a menu option or a slash command.